**We deploy one agent harness against several Claude models. How should it inject new operator instructions during a session without touching the cached system prompt?**

Give the harness two paths and select by model. Where the model supports mid-conversation system messages, append a `{"role": "system", ...}` message to `messages[]`. It needs no beta header, and a supporting model treats it as an instruction carrying operator authority rather than as text from the user. Where the model lacks that support, fall back to a `<system-reminder>` text block placed in the user turn. Both routes avoid editing the system prompt itself, which matters because changing it mid-session invalidates the prompt cache.